**A colleague told me Claude Fable 5.2 replaced the earlier Fable releases, so our `claude-fable-5-1` config is dead. True?**

No. Claude Fable 5.2 is the current Fable and the successor to Claude Fable 5.1, but the earlier two models still have the status Active. Three Claude Fable models are in the current lineup:

- Claude Fable 5.2, alias `claude-fable-5-2`
- Claude Fable 5.1, alias `claude-fable-5-1`
- Claude Fable 5, alias `claude-fable-5`

Your `claude-fable-5-1` string is therefore a valid model ID on the Claude API. Token limits match across the three: each has a 1M context window and a 128K maximum output. If you do upgrade, plan for it, because Claude Fable 5.2 has four breaking changes relative to Claude Fable 5.1.